**An error to inspect, not to retry**

One customer's refresh fails on every call, and it is meant to: their refresh token must not be sent again. With Anthropic's Python sample for Linked billing (Claude Platform OAuth beta), the stored record tells you why, next to the `on_hold` flag:

```python
hold_reason: str | None = None  # "lost" or "invalid_grant"
```

Check the error too. When just the write to your secret store failed, it carries tokens to save in `new_tokens` (TypeScript, Java, PHP: `newTokens`; C#, Go: `NewTokens`). The error from `refresh_connection()` is `RefreshOnHoldError`, called `RefreshOnHoldException` in C#, Java and PHP.